**Why raise a LiteLLM timeout for Claude Opus 5.6?**

Anyone calling Claude Opus 5.6 through LiteLLM, or with a client that waits for text to appear, should allow a longer timeout. The reason is when thinking summaries are delivered: on this model, each one comes after the reasoning finishes rather than during it. A chat screen that relied on streaming those summaries needs another progress signal, or it can use thinking titles (beta) in their place. The change applies when migrating from Claude Opus 5.5 or an earlier Opus model back to 4.1, and from Claude Sonnet 5.5 or Sonnet 5.